**What Claude Tag pairing covers in Slack**

Pairing covers the whole Slack workspace, so after launch people can tag Claude Tag in any channel it has joined. It joins the public channels selected at launch, if the Launch step lists any. After that, members bring it in one channel at a time. It joins on its own only where an admin has set an auto-join channel-name rule. Claude Tag can also be limited to specific channels, for a pilot for example.